# `/runbook` With and Without Connectors: A Comparison

Anthropic's Operations plugin includes the `/runbook` command, which writes or revises a runbook, a step-by-step procedure for a recurring operational task. The command takes one argument, the process or task name, and its usage line is:

```
/runbook $ARGUMENTS
```

According to the plugin's README, all of its commands work standalone from the context and details that the user provides, and they do more when MCP connectors link them to other tools. The runbook skill names two kinds of connector through placeholders: `~~knowledge base` and `~~ITSM` (IT service management).

| Connected tool | What the skill tells Claude to do |
|---|---|
| Knowledge base (`~~knowledge base`) | Search for existing runbooks to update instead of creating one from scratch, and publish the completed runbook to the ops wiki |
| ITSM (`~~ITSM`) | Link the runbook to related incident types and change requests, and auto-populate escalation contacts from on-call schedules |

The knowledge base connector affects the start and the end of the work: where the draft comes from and where the finished document goes. The ITSM connector affects the runbook's links and its contacts. Each set of actions applies only if that connector is connected.

Escalation contacts have their place in the template's Escalation table, whose columns are Situation, Contact and Method. Two other tables appear in the template: Troubleshooting, with Symptom, Likely Cause and Fix, and History, with Date, Run By and Notes. The Rollback section has no table and describes how to undo the procedure if something goes wrong.